**Q: How does prompt caching on the Claude API work, and why should a harness designer care?**

Caching works from breakpoints that you set in the prompt. The Claude API writes the context up to a breakpoint to the cache, and it checks whether the context matches any prior cache entries. Cost is the reason to care: cached tokens are cheaper than base input tokens. An agent harness, meaning the loop, tools and context management wrapped around the model, has to resend past actions, tool descriptions and instructions on every turn because the Messages API is stateless. Anthropic's April 2, 2026 article on agent harness design therefore recommended designing the harness to maximize cache hits.